Keiko keeps every work login in a password manager, and she has been searching the Claude Console for a place to set a password so that she can add one more entry. She won't find it, because it's not possible to create a dedicated password for a Console account at this time. The Claude Console login page offers two options instead. With "Continue with Google," she enters her Google email address and her Google password. With "Continue with email," she enters her address and receives a login link in a message titled "Secure link to log in to Claude Console." Keiko can choose whichever of the two she prefers.